**Will Claude narrate every tool call, and do I need interleaved thinking for it?**

*My UI reserves one status line per tool call, and I figured these notes were a side effect of interleaved thinking.*

Both assumptions need adjusting. On Claude API models that support progress updates (beta), such as Claude Mythos 5.2 or Claude Opus 5.5, an update is a short `thinking` block written before a tool call. A tool call gets at most 1 update, so you never have several to merge. Claude can skip any of them, though, so your UI has to handle calls with no note.

Updates are also independent of interleaved thinking. They show up with it or without it, and a single response can contain both.